An inventory server that Kwame runs over the Model Context Protocol (MCP) offers the model a stock lookup. He needs to recognise when the model is asking for that lookup, and with which arguments.

His server gets model output through sampling (`sampling/createMessage`). Proposal SEP-1577 (created 2025-09-30) defined a content type for these requests, carried in assistant messages:

```typescript
interface ToolUseContent {
  type: "tool_use";
  name: string;
  id: string;
  input: object;
}
```

Kwame looks for blocks whose `type` is `"tool_use"`, picks the tool by `name`, and passes `input` as its arguments. The server has to run the tool itself. He keeps the `id`, because every assistant tool use in the next request MUST be balanced by a user message holding the matching tool result. SEP-1577 has Final status and is a historical record, so the current MCP specification decides the exact requirements.